**Organization-wide plugin rollout**

Rolling out a plugin to a whole organization means reaching two audiences with one plugin: members who work in claude.ai and Cowork, and developers who work in the Claude Code command line. On Team and Enterprise plans, plugin availability in **Organization settings** covers the first audience, while managed settings hold plugin policy for the command line. An organization can decide between the two or use them together.